A `path_prefix` passed to `client.beta.memory_stores.memories.list` should end in a slash when it names a directory. The slash keeps similarly named paths out: `"/notes/"` matches `/notes/a.md` but not `/notes_backup/old.md`. The parameter scopes listings of a Claude Managed Agents memory store (public beta), a collection of text files addressed by path. In the Python SDK:

```python
for m in client.beta.memory_stores.memories.list(store.id, path_prefix="/notes/"):
    print(m.path)
```

A separate parameter, `depth`, bounds the tree walk.